**A tool call is missing and nothing failed**

An agent asks Claude to look up flights and hotels, and only the flight call appears in the response, with no error attached. On models later than Claude 5.5, this silent shortfall is a possible outcome when tools are defined with `strict: true`. It can follow a call that broke its schema, or one that referred to a client tool absent from the request. The Claude API feature involved is strict tool use, which makes tool inputs follow the developer's JSON Schema.